**Q: Why would a company start its agent rollout with research and reporting instead of something bigger like financial planning?**

The 2026 State of AI Agents Report on claude.com argues that research and reporting is a high-leverage place to begin because that work spans every function and level of an organization. Starting there builds institutional comfort with AI agents before they are used in more sensitive or complex workflows. In the report's view, an organization that gets research and analysis agents working can set up governance frameworks, develop internal expertise and show a return on investment (ROI). Those results then speed adoption for higher-stakes uses, and the report names financial planning and supply chain decisions as examples.